**Admin duties in Claude Desktop on 3P**

Claude Desktop on 3P, meaning Claude Desktop running on a third-party inference provider, gives admins more to own than Claude Enterprise did. After the move they are responsible for the cloud account, the device configuration, cost controls, and monitoring. Settings are managed in one of three places: the web-based Enterprise Admin Console, an MDM profile, or a bootstrap server. The console lets admins add users and groups, connect SSO and SCIM, and set permission policies for each group. With MDM or a bootstrap server, access is managed through those tools and the cloud provider's identity tools.